Two kinds of Compliance Access Key differ in reach on the Security posture endpoint of Claude Platform's Compliance API. One issued for a single organization can name that organization and no other; one issued for the parent organization can name whichever linked organization is needed. In both cases the identifier comes from List organizations, as the linked organization's `uuid`. Supplying some other value makes the call fail with 404, so that `uuid` is what belongs in `organization_id`.